**Test set (eval hill-climbing)**

The test set holds every eval case that was not assigned to train when a Claude-powered app is hill-climbed, meaning changed and re-scored round after round against a fixed eval. It is scored in each round together with train, yet its transcripts stay closed to the analyzer, the step that reads transcripts and proposes changes. Its score has two jobs: it decides which round wins, and it serves as the headline number. This train/test arrangement is the default data split.